**Where the Skills, Plugins and Connectors tables went**

Users of a third-party (3P) Claude Desktop deployment who look in Settings for the old Skills, Plugins and Connectors tables will not find them after v2.2553.0, released on 2026-09-17, though Memory was relocated under Settings then. The tables gave way to searchable lists with an Add menu, and each item has a page of its own. Those lists are on the full-page Customize view.